Reading or changing the plugins of a Claude Tag bundle uses a single path, `/v1/organizations/claude_tag/bundles/{bundle_id}/plugins`: GET reads and POST updates. Either way the Anthropic Go SDK hands back `*anthropic.BetaClaudeTagBundlePlugins`. The read needs an `anthropic.BetaOrganizationClaudeTagBundlePluginGetParams` value and the change needs an `anthropic.BetaOrganizationClaudeTagBundlePluginUpdateParams` value, passed after `ctx` and `bundleID`. These two beta calls, `Get` and `Update`, are the only methods listed on `client.Beta.Organization.ClaudeTag.Bundles.Plugins`.

```go
current, err := client.Beta.Organization.ClaudeTag.Bundles.Plugins.Get(ctx, bundleID, query)
updated, err := client.Beta.Organization.ClaudeTag.Bundles.Plugins.Update(ctx, bundleID, params)
```